`trade-study-report`, a Claude for Manufacturing skill, treats its decision memo as a controlled document. The memo follows the plant's own trade study template and is never restyled. When no template is on file, the skill uses a plain neutral format and states that the template is missing. The house artifact style is reserved for one thing: a separate internal comparison view that the team refers back to in review.